**Q: I'd rather hand off a whole legal task than steer each step myself. Does the GC AI plugin for Claude have anything that works on its own, and what do I get back?**

It does: `gc-ai-analyst`. According to the plugin's Claude marketplace listing, `gc-ai-analyst` autonomously runs a complete GC AI legal task end to end. The work the listing names is uploading documents, running a review playbook, or asking grounded questions. In this plugin, grounded questions are ones based on your own files in your GC AI legal knowledge base. What you receive is a report: `gc-ai-analyst` comes back to you with cited findings.